**Interview question: keeping an agent on task between tool calls**

*Prompt:* An invoicing agent on the Claude API sometimes skips a validation step. How would you remind it for a single turn on a model with preserved thinking, where editing history invalidates later thinking?

*Strong answer:* Append a turn-scoped system message after the user message that holds the `tool_result` blocks, and send the beta header `mid-conversation-system-clear-at-2026-08-21`.

```json
{
  "role": "system",
  "clear_at": "next_user_message",
  "content": "Check that line items add up before you issue the invoice."
}
```

*Follow-up: when does it expire, and can you delete it then?* The API clears it at the next user message, including one with only tool results, and Claude stops reading it. It remains in `messages` unchanged. Removing or rewording it invalidates later thinking, so the only reason to remove it is content that must be removed.

*Follow-up: why not add one after each tool result?* Claude Sonnet 5.5 can ignore operator instructions and reminders as a prompt injection when they come that often.

*Follow-up: what else can a system message carry mid-loop?* An updated value that originates with the operator, such as a new invoice prefix, subject to the same Claude Sonnet 5.5 caution. A customer's words don't belong there. Claude Sonnet 5.5 and Claude Haiku 5.5 can disregard a user's words as an injection when a system message delivers them after tool results.

*Follow-up: what if the header or system messages are unavailable?* Without the header, a plain system message works but never clears, so reminders pile up. Mid-conversation system messages are limited to certain platforms and models, and on those platforms all models with preserved thinking accept them. A model that takes none gets the reminder as a text block in the user message.